Late in a long refactoring day, a mobile developer hits her 5-hour usage limit in the Code tab of Claude Desktop. She already knows her next three instructions and has been pasting them into a text file so that a failed send doesn't cost her the wording.

The text file is unnecessary. Claude Desktop v1.46388.1, released 2026-09-04, added a queue in Code for messages sent while the 5-hour usage limit is reached. Such messages wait above the composer, the box where you type, instead of failing. She can edit a waiting message, cancel it, or send it when she is ready.

A later release, v1.49585.0 on 2026-09-08, added automatic sending: held messages go out when the limit resets, and they can still be edited, canceled, or sent early.